Control over an eval improvement loop for a Claude-powered app stays with the developer, who chooses what gets changed, the number of rounds and the stopping point. The loop of running the eval, editing the code and re-running does not begin until the developer has approved a plan. In the `/claude-api hillclimb` workflow, that required approval is the plan sign-off.